A computer science student opens his first pull request against the official Ruby SDK for the Claude API and sees files listed as changed that he never touched. He also notices a branch called `next` and wonders whether he should have aimed there.

CLAUDE.md in anthropics/anthropic-sdk-ruby answers both points. The unrelated "changed" files are the mark of a stale base, and the remedy is to rebase onto the current default branch before asking for review. The default branch, `main` on the public repo, is also the correct target for pull requests.

The `next` branch is off limits. It belongs to release automation, and contributors should neither open PRs against it nor push to it, because a commit that lands there outside the release flow breaks the sync. The student keeps `main` as the target, rebases, and then requests review.